**Diagnosing a 400 or 404 when listing a role's permissions**

If no role matches the ID in the path, the Claude API's List RBAC Role Permissions endpoint (role-based access control, available to Claude Enterprise organizations only) answers with HTTP 404 and the code `rbac_role_not_found`. Two other endpoint-specific codes, `organization_type_not_supported` and `parent_organization_required`, share HTTP 400, so the status alone does not distinguish them. General HTTP errors are possible as well. The place to read the specific code is `error.details.error_code` in the response body.

```bash
curl -s https://api.anthropic.com/v1/organizations/rbac_roles/$RBAC_ROLE_ID/permissions \
    -H 'anthropic-version: 2026-10-21' \
    -H "Authorization: Bearer $ANTHROPIC_API_KEY" \
  | jq -r '.error.details.error_code'
```